An in-house counsel is weighing whether to take a dispute to trial. She wants numbers on the judge, on the opposing firm, and on how verdicts have come out, both in general and for one particular lawyer. The Trellis plugin for Claude, found in the Claude marketplace, has an Analytics group of tools, all prefixed `Analytics-`, and four of them line up with her questions:

```
Analytics-get_judge_analytics
Analytics-get_lawfirm_analytics
Analytics-get_verdict_stats
Analytics-get_verdict_stats_by_attorney
```

The first covers judges and the second covers law firms. The last two both concern verdict statistics, one overall and one by attorney. According to the Trellis listing, judge and opposing counsel analytics is one of the plugin's uses, and the plugin gives Claude direct access to the largest state trial court dataset in the U.S.